**Recipe: a dependency-update agent with its own commit identity**

The goal is an agent on a self-hosted Claude Managed Agents server that bumps package versions, pushes small commits to dedicated branches, and signs them with a recognizable author name.

1. **Open the two gates.** Git starts closed. With no `git.allowed_hostnames` (`CMA_GIT__ALLOWED_HOSTNAMES`), the server accepts no repositories, and with no `git.allowed_push_refs` (`CMA_GIT__ALLOWED_PUSH_REFS`), agents can't push.
2. **Name the author.** Agent commits default to `Claude` and `noreply@anthropic.com`. Change `git.commit_author_name` (`CMA_GIT__COMMIT_AUTHOR_NAME`) and `git.commit_author_email` (`CMA_GIT__COMMIT_AUTHOR_EMAIL`) together.
3. **Shrink the byte limits.** Version bumps are small, so the defaults are generous: 2 GiB (`2147483648`) for one push in `git.max_push_bytes`, and 8 GiB (`8589934592`) in `git.max_session_transfer_bytes` for the uploads plus downloads that one server carries for one session. Neither can go below `1048576`, except that the session limit takes `0` to mean unlimited.

```yaml
git:
  allowed_hostnames:
    - github.com
  allowed_push_refs:
    - refs/heads/deps/
  commit_author_name: Dependency Agent
  commit_author_email: deps-agent@example.com
  max_push_bytes: 52428800
  max_session_transfer_bytes: 1073741824
```

Here a push can send 50 MiB and a session can move 1 GiB. The trailing slash in `refs/heads/deps/` allows every branch under it.

4. **Apply the edit.** On Docker Compose, the block belongs in `compose.config.yaml`. From the directory that holds the file, run `docker compose restart cma-server`, then check that `docker compose ps cma-server` shows `healthy`. The restart succeeds even if the server can't start.